Developers who want to adjust an individual member of Anthropic's computer use toolset do so through `configs`, which allows each member to be configured. Those who want zoom do not have to turn it on, because it starts enabled by default. Both behaviors belong to the version Anthropic announced when computer use left beta, named `computer_toolset_20260801`.